An integration that must both receive Zoom events and call APIs should be a General App or a Server-to-Server OAuth app with webhooks added. That is the advice the Zoom plugin for Claude gives in its App Types reference. Only when events are the whole requirement does it point developers to the remaining Zoom Marketplace type, Webhook Only.